**Links for a PHP project's README about its Claude dependency**

A maintainer documenting which library the project uses to call the Claude API from PHP has two links worth including. Readers who want to look at how the Anthropic PHP SDK is written can be sent to its code on GitHub, at `https://github.com/anthropics/anthropic-sdk-php`. Those who want the package listing that matches the name used with Composer can go to Packagist, at `https://packagist.org/packages/anthropic-ai/sdk`.